Dropping `acme/docs` from the GitHub repositories that Claude may read from Slack is a repository change, and so is granting write access to a new repository. Both alter the lists on a Bundle, the Claude Tag object that gives Claude GitHub access wherever it is attached in Slack. Such a change records an event, and that event is one of the Claude Tag Activity Feed events. Claude Enterprise organizations, and no others, can make these changes from code with the beta Claude Tag API.